A Claude Code task depends on something local, but the laptop can't remain on. What to do depends on the local thing. A laptop database or an interactive sign-in stays on the machine, so arrange to keep the computer running, as Remote Control (steering the local session from a phone or browser) requires. Code and configuration can be pushed to the repository, which makes a cloud session in a cloud VM workable. A half-finished terminal session follows that route too: push the completed part, then open a new cloud session with a description of the remaining work.